**Capturing CLI stderr output in a Python agent**

To collect what the Claude Code CLI writes to standard error, a Python Agent SDK application provides a function that takes a string and returns `None`. That function is assigned to the `stderr` option of `ClaudeAgentOptions`, which has no callback by default. Code that still sets `debug_stderr` gets nothing from it, because that option is deprecated and its value has no effect.

```python
from claude_agent_sdk import ClaudeAgentOptions

captured: list[str] = []
options = ClaudeAgentOptions(stderr=captured.append)
```